A bike-share operator gave its maintenance agent exactly one helper: an inexpensive log reader with a narrow set of tools. Then a session showed work going to a helper that nobody had created, running on the lead agent's own model.

That helper was an inline agent. In Claude Managed Agents (beta), a coordinator (the agent that delegates) can hand work both to its listed roster and to agents it defines itself, because `subagents.inline_agents` is on by default. Inline agents run on the coordinator's model with all of its tools, which defeats a roster built to pin cheaper workers or narrow tool sets. The fix, in Python:

```python
multiagent={
    "type": "multiagent_20261001",
    "subagents": {
        "type": "enabled",
        "predefined_agents": [log_reader.id],
        "inline_agents": {"type": "disabled"},
    },
    "workflows": {"type": "enabled", "predefined_agents": [log_reader.id],
                  "inline_agents": {"type": "disabled"}},
}
```

When dynamic workflows are on, as here, the `workflows` member needs the same treatment.